**Decision guide: three common Nextflow setup problems**

The installation guide of the nextflow-development skill, part of Anthropic's bio-research plugin, lists three common issues, each with a short fix. The symptom determines which one to apply.

**Is Nextflow not found?** The guide's quick install places the Nextflow binary in `~/bin/`, so that folder has to be on PATH, the variable listing where the shell looks for commands. The fix writes the PATH change into the shell configuration file `~/.bashrc` and then reloads that file:

```bash
echo 'export PATH="$HOME/bin:$PATH"' >> ~/.bashrc
source ~/.bashrc
```

**Is the Java version wrong?** According to the guide, Nextflow needs Java 11 or later. Running `java -version` shows which Java is in use, and `nextflow -version` checks Nextflow itself. If the version is wrong, the JAVA_HOME environment variable should be pointed at Java 11, with the real location substituted for the placeholder path:

```bash
export JAVA_HOME=/path/to/java11
```

**Does Docker report permission denied?** Here the guide adds the current user to the `docker` group. The command is only the first half of the fix, since the user then has to log out and back in:

```bash
sudo usermod -aG docker $USER
# Log out and back in
```

The three fixes finish differently. The PATH fix ends by running `source ~/.bashrc`, the Java fix consists of a single `export` command, and the Docker fix is the only one of the three that calls for a fresh login.